A roofing inspection service sends drone photos to Claude. The team prototyped on the Claude API and is moving to Amazon Bedrock, and some photos come to 7 MB after base64 encoding. The upload validator they wrote for the prototype lets those through.

The validator needs a per-platform threshold, because the maximum size of one image differs:

- Claude API: 10 MB (base64-encoded)
- Claude Models on Google Cloud (Google managed): 10 MB (base64-encoded)
- Amazon Bedrock: 5 MB (base64-encoded)
- claude.ai: 10 MB

A 7 MB encoded photo fits the Claude API but exceeds Amazon Bedrock's limit, so it has to be reduced first. The check should measure the base64-encoded size.

Pixel dimensions are capped as well, at 8000x8000 px for each image. A stitched roof panorama 9,000 px wide is over that maximum regardless of its file size. API requests with more than 20 images face a stricter dimension limit.